Yuki, a hobbyist app developer on the Claude Pro plan, is linking her Hotmail account so Claude can dig through old order confirmations. Reading the authorization request out of habit, she spots two entries beyond the mail, calendar, and file permissions she expected, and wonders what they give Claude.

The two entries are `openid` and `email`. When someone signs in to Claude's Microsoft 365 connector with a personal Microsoft account, the sign-in requests both of them on top of the Microsoft Graph permissions such as `Mail.Read` and `Calendars.Read`. The result is that Claude receives the email address of the account being connected, in Yuki's case her Hotmail address.

This is the standard personal-account sign-in, offered on Free, Pro, Max, and Ultra plans. Team and Enterprise plans don't show the personal account option.